**Restarting the dispatcher and egress gateway together**

Once an environment's sandbox chart has been upgraded during the self-hosted Claude Managed Agents migration to Agent Sandbox `v1beta1` on GKE, its dispatcher needs a restart, and so does its egress gateway if it has one. A failed `helm upgrade` stops the migration at this point, because later steps are allowed only after a successful one. One command in the environment's namespace, with no deployment name given, handles both restarts:

```bash
kubectl -n cma rollout restart deployment
```